**`CLAUDE_CODE_FORK_SUBAGENT` in Claude Code**

`CLAUDE_CODE_FORK_SUBAGENT` is the variable that turns on forked subagents in external builds of Claude Code. Claude Code 2.1.117, released April 22, 2026, made it possible to enable the feature on those builds by setting the variable to `1`:

```
CLAUDE_CODE_FORK_SUBAGENT=1
```

Running `claude --version` shows whether an installation is at 2.1.117 or later.